Anthropic's webinar page for "Claude for Nonprofits: A Staff Guide to Making Claude Useful on Day One" describes a habit it says most nonprofit staff on Claude share. They open a chat, paste something in, get "a decent but generic answer," and go back to doing the job by hand. The page tells them "It isn't you." Its explanation is that the work that matters sits in their files, their donor records and their colleagues' heads, and Claude can't see any of it yet.